**In the Python SDK, how do `mcp_servers` and `tools` link up when the server is reached over an MCP tunnel?**

They link by name: `mcp_server_name` in the `mcp_toolset` tool matches the server's `name` in `mcp_servers`. This Messages API call uses `claude-opus-5-6`, the MCP connector's `mcp-client-2025-11-20` beta, and a server behind an MCP tunnel (research preview on Claude Platform):

```python
client = anthropic.Anthropic()

response = client.beta.messages.create(
    model="claude-opus-5-6",
    max_tokens=1000,
    messages=[{"role": "user", "content": "Use the hello tool to greet tunnel."}],
    mcp_servers=[
        {
            "type": "url",
            "url": "https://echo.YOUR_TUNNEL_DOMAIN_HERE/mcp",
            "name": "echo",
        }
    ],
    tools=[{"type": "mcp_toolset", "mcp_server_name": "echo"}],
    betas=["mcp-client-2025-11-20"],
)

print(response)
```

Here both values are `echo`. Replace `YOUR_TUNNEL_DOMAIN_HERE` with your tunnel domain, and send the request in the workspace where the tunnel was created.